A user who wants to revise an artifact made in Claude Cowork before August 19, 2026 will find that editing it in place isn't possible, because it is a live artifact. The route to an editable version starts at the "Share" button on the open artifact, which offers the choice to republish it as a new artifact. After republishing, edits work as they do for any other Claude artifact. With chat and Cowork combined in the new Claude experience, the steps may appear differently.